A small team running a travel-planning agent on Claude Fable 5.2 suspects that its history trimming is discarding the model's earlier reasoning. They have captured many conversations and want evidence before spending money on resending them.

Claude Fable 5.2 has preserved thinking, meaning each `thinking` block is bound to the system prompt, tools and messages that came before it, and an edit to those fails a check on replay. The Claude API's token-counting endpoint, `/v1/messages/count_tokens`, runs that check, costs nothing and samples nothing. That makes it the cheapest first pass. The team replays its captures there in `error` mode, where `prefix_mismatch_behavior` is `"error"`, and each 400 marks a break. The replay script `drop_block_probe.py` does this:

```text
python3 shared/preserved-thinking-migration/drop_block_probe.py captures/ --yes --count-tokens --mode error
```

A paid `/v1/messages` replay comes after this free pass.